**Q: One of our presses ran extra hours nobody scheduled, and availability came out above 100%. My understanding is that the Claude for Manufacturing daily report leaves that figure alone instead of capping it. Correct?**

Correct. Availability is one of the three components of OEE (overall equipment effectiveness), shown separately from performance and quality in the report. According to the daily-production-report skill in Anthropic's Claude for Manufacturing plugin, availability can exceed 100% when a machine ran unscheduled overtime. The instruction to Claude is short: "Report it; do not clamp it." Your press's availability should therefore appear at its computed value rather than being cut down to 100%.